The `/standup` skill in Anthropic's Engineering plugin calls itself "supercharged" when the user connects their tools. Each of four kinds of tool contributes something to the standup update. Source control supplies recent commits and PRs (pull requests). A project tracker supplies ticket status changes. Chat supplies relevant discussions and decisions. CI/CD supplies build and deploy status. The skill is defined in the knowledge-work-plugins GitHub repository.